Jonas maintains an internal dashboard at an agency with many client projects. One automation identity has been added to dozens of workspaces, yet his dashboard always stops at twenty rows.

Twenty is the default page size of the Claude API's List Workspaces For Service Account endpoint, `GET /v1/organizations/service_accounts/{service_account_id}/workspaces`. Two optional query parameters control pagination. `limit` sets the number of results per page, with a default of 20, a minimum of 1 and a maximum of 100. `page` takes an opaque cursor, meaning a value copied unchanged from a previous response's `next_page`.

```bash
curl "https://api.anthropic.com/v1/organizations/service_accounts/$SERVICE_ACCOUNT_ID/workspaces?limit=100" \
    -H 'anthropic-version: 2026-10-21' \
    -H "Authorization: Bearer $TOKEN"
```

Here `$TOKEN` holds an OAuth access token with the `org:admin` scope, since Admin API keys are not accepted. If `next_page` is not null, Jonas sends its value as `page` in the following request.